Following REST habit, a developer at a ticketing company makes his prompt-screening server answer 403 when it rejects a prompt. His proxy also redirects URLs that lack a trailing slash.

Both choices break Inference hooks, the Claude Enterprise feature that collects allow or deny verdicts from an AI security server. A verdict of either kind has to arrive as HTTP 200 with a valid verdict body. **Test connection** names three response problems:

| Result | Meaning |
| --- | --- |
| Non-200 status | The status was something other than 200. Redirects aren't followed and count as failures. |
| Unparseable response | A reply came, but its body isn't a valid verdict. |
| Timeout | No verdict arrived within the timeout. |

He should return 200 with the deny expressed in the verdict body, and save the final URL so no redirect occurs.